How widely a change should apply decides where you make it for Claude Code's PR Steward agent on GitHub. Guidance meant for all contributors' pull requests in a repository goes in `.claude/skills/steward/SKILL.md` in that repository. Preferences covering all of your own pull requests, such as switching the agent off, limiting it, picking what it works on, or entering instructions, belong in your claude.ai settings. A request about a single pull request that you opened is a comment there that begins with `@claude`.